**Q: With that many lawyers signing up so fast, I'd guess SuperLawyer ran into capacity trouble early on. Did it?**

It did. Anthropic's case study on Law&Company reports that SuperLawyer, the Claude-powered legal assistant, initially faced scaling challenges as its user numbers surged. The fix it needed was an expansion of its API usage limits. Law&Company resolved the issue quickly with support from Anthropic's customer service team, which kept the service reliable. The growth behind the strain was considerable: the same case study says SuperLawyer attracted 6,000 users, 20% of South Korea's practicing lawyers, within 180 days.